**Q: I'm writing a parser for Claude's Google data controls response. What do the `cmek` and `storage` parts look like inside?**

The example response of the Claude API's beta endpoint Update Google-Managed Data Controls shows this shape for the encryption key control (`cmek`) and the storage control (`storage`):

```json
{
  "cmek": {
    "retired_keys": [
      {
        "expires_at": "2026-09-29T09:14:03Z",
        "external_key_id": "ekey_01SDCCSbTxrXDpWc1phhtcfK",
        "region": "us"
      }
    ],
    "type": "disabled"
  },
  "storage": {
    "retired_buckets": [],
    "type": "disabled"
  }
}
```

Each control has a `type`, which is `"disabled"` for both here. Under `cmek`, `retired_keys` is a list whose entries carry `external_key_id`, `region` and `expires_at`. Under `storage`, `retired_buckets` is a list, empty in this example.